A general counsel has asked her product lawyer what the real risk is in a new feature, and she has twenty minutes before she has to choose a path. She does not want to sit through slides, and she does not want a long write-up that goes into a folder unread.

The feature-risk-assessment skill in the product-legal plugin of Anthropic's claude-for-legal repository is built for that moment. Its output is a standalone document of 2-4 pages. The skill describes the result as "not a slide deck, not a memo to file" but a decision document: something a person reads and then decides on. The length and format follow from that purpose. Like other product-legal outputs, it is a draft for attorney review, so the lawyer checks it before handing it to the general counsel.